**Which shape will `GET /v1/files` return? A decision guide by header**

The list endpoint of the Claude Files API answers differently depending on the `anthropic-beta` values a request carries. Work through the cases in order.

1. **`files-api-2025-04-14` is present.** You get the beta shape, `{ data, has_more, first_id, last_id }`, and page with `before_id` and `after_id`.
2. **`managed-agents-2026-04-01` is present and `files-api-2025-04-14` is not.** You get the stable shapes plus a compatibility affordance on this endpoint. The list carries `has_more`, `first_id` and `last_id` next to `next_page`, and `before_id` and `after_id` are accepted, though not together with `page` or `ids[]`.
3. **A later Managed Agents beta version, or no beta header.** You get the plain `{ data, next_page }` shape. Send `next_page` back as the `page` query parameter.

With an SDK, the first header may be sent without your asking, so the installed version matters. The beta Files namespace (`client.beta.files` in Python) stopped sending `files-api-2025-04-14` in these releases: Go 1.68.0, Ruby 1.67.0, Java 2.59.0, C# 12.44.0, PHP 0.45.0, TypeScript 0.122.0, Python 1.2.0, and Rust 0.1.0, which was Rust's first release. At or above those numbers, that namespace returns the same shapes as the stable one, with `Beta`-prefixed type names.

Below those numbers, such as a Python SDK older than 1.2.0, beta-namespace calls fall under case 1, and the namespace's types mirror the `files-api-2025-04-14` responses. If your pagination loop is written against those types, hold the SDK at an earlier release, rewrite the loop around `page` and `next_page`, and upgrade afterward.